**Briefly running, then idle again, and the agent said nothing**

A thread may wake up and fall idle once more without any agent response in between. The trigger can be a single answer among several pending calls, a message that was accepted, a message originating within the session, or the removal of a tool whose call was waiting. Any of these can move the status to `running` before every waiting call has been answered. In Claude Managed Agents with async tools (beta), this is the early exit from `requires_action`, which otherwise ends with the answer to the final waiting call.